**I expected the repo URL to be an environment setting in Claude Managed Agents, but I can't see where it fits. Where is a GitHub repository configured?**

It is configured on the session. A GitHub repository is mounted as a session resource, which is an entry in the `resources` array that you pass when creating the session. The entry has four keys: `type` set to `github_repository`, the repository's `url`, the `mount_path` where it is mounted, and an `authorization_token`, which is a GitHub token such as `ghp_...`.

In the Anthropic PHP SDK:

```php
$resources = [
    [
        'type' => 'github_repository',
        'url' => 'https://github.com/org/repo',
        'mount_path' => '/workspace/repo',
        'authorization_token' => 'ghp_your_github_token',
    ],
];
```

Pass this array as the `resources` argument of `$client->beta->sessions->create`. This example mounts the repository at `/workspace/repo`.